# Side by side: one calculator call versus four

Two entries in the sample report of the Claude Cookbook "Tool evaluation" recipe (September 2025) show how much a tool's undocumented syntax can change a run. The recipe's Python agent loop uses the Anthropic SDK and `claude-sonnet-4-6`. Both tasks used the same example `calculator` tool, which accepts a lone `expression` parameter and has no description in its schema.

**Photon energy.** The agent needed E = hc/λ for a 550 nm wavelength and sent `6.626e-34 * 3e8 / (550e-9)`. Scientific notation works in this tool, so the first try returned 3.614181818181818e-19. The task finished in 8.61 seconds. Its Tool Calls field, which is JSON mapping each tool name to a count and a per-call list of durations, shows the single call:

```json
{"calculator": {"count": 1, "durations": [8.845329284667969e-05]}}
```

**Quadratic root.** Solving 3x² - 7x + 2 = 0 requires a square root. The agent tried `sqrt` and got an error, then hit a second error with `^`. It succeeded by writing the root as a power of 0.5:

```python
(-(-7) + ((-7)**2 - 4*3*2)**0.5)/(2*3)
```

That returned 2.0, the larger root. Here the `count` was 4, the `durations` list had four entries, and the task lasted 16.37 seconds.

**What the two agents said.** Both answers were marked correct, and the feedback overlapped. Each agent found the name "calculator" clear. One called the `expression` parameter intuitive and the other straightforward, and both wanted its acceptable syntax documented. Both also pointed out the missing tool description, including the photon agent, whose run had no errors at all.